**sentry-autofix: GitHub requirements**

The sentry-autofix quickstart (anthropics/claude-quickstarts), in which a Claude Managed Agents session fixes Sentry errors, has two GitHub requirements. The repository's default branch must have a ruleset that requires a pull request. You also need a fine-grained token for that one repository, with Contents and Pull requests set to read and write. The token's Workflows permission must be left off.